Say one email address is tied to more than one Claude account, and you're reaching out for help with deletion. Your message needs to state which accounts you want deleted. Anthropic's support team needs that specification whenever multiple accounts share the same email address. Since a deleted Claude account can't be recovered, export any data you want to keep on web or desktop beforehand.